Sofia is an independent developer preparing to launch a writing assistant built on the Claude Agent SDK. To keep things simple, she sketches a sign-in screen where users enter with their existing claude.ai account, so that her product would run on those users' claude.ai rate limits.

That design is not permitted by default. Unless it has previously approved the arrangement, Anthropic does not allow third-party developers to offer claude.ai login or claude.ai rate limits for their products. The rule explicitly covers agents built on the Claude Agent SDK. Sofia has no prior approval, so both the sign-in screen and the plan to rely on those rate limits have to go. What she should use is API key authentication, whose methods the Agent SDK Quickstart describes as part of installing the SDK and setting an API key.